The `aws-external-anthropic` prefix names the IAM service behind access control for Claude Platform on AWS, and its resource type is `workspace`. Every API route corresponds to an action in this namespace. Those actions are named by the AWS `VerbNoun` convention, with verbs chosen so that the `Get*` and `List*` wildcards produce a clean read-only boundary. Managed policies are available for common access patterns.